For test data, Anthropic's On-Call Kit, a reference implementation for putting Claude in a team's incident channel, ships made-up incident conversations. One of them follows a sample `runner-capacity` alert from firing through triage to resolution: the on-call engineer runs the read-only command `kubectl get nodes | grep NotReady`, compares node image and driver versions with the last known good ones, finds the autoscaler stuck on cloud API errors, and fixes it with a restart. The label "FICTIONAL — test fixture" marks the events as invented. That thread, dated 2026-06-30, is stored in anthropics/oncall-kit at `test-fixtures/corpus/threads/INC-2034.md`.